The Common Room watchlist skill assigns next steps by type of change. For an intent or engagement spike, the step is to research the account with the account-research skill or draft outreach to the person engaging with the compose-outreach skill. When a buyer or champion left an account, the step is a note on that account and a buying committee check, which goes through account-research.